A data engineer runs an unattended cleanup job built on the TypeScript Agent SDK. She marked the in-process MCP tool `drop_table` as needing approval, but she wrote no approval handler. Every attempt by Claude to call it is denied.

The marking is `permission_policy: "always_ask"` in the server's `tools` policy list, which needs Agent SDK v0.3.301 and Claude Code v2.1.301 or later. If both `canUseTool` and `permissionPromptToolName` are omitted, or `permissionPrompts` is set to `'none'`, an `always_ask` call that still needs approval is denied unless a `PermissionRequest` hook allows it.

She can allow the call from a `PermissionRequest` hook. Alternatively, she can supply a callback and make sure `permissionPrompts` isn't `'none'`:

```typescript
canUseTool: async (toolName, input) => {
  console.log(`Approval requested for ${toolName}`);
  return { behavior: "allow", updatedInput: input };
}
```